**Q: After payroll runs, how does Anthropic's small-business plugin get the numbers into my accounting software? Does it always post them for me?**

Not always. The payroll-prep skill's Books Sync reference, in the GitHub repository anthropics/knowledge-work-plugins, describes two routes to the ledger. If the connector (the link between Claude and your ledger) has a journal-write path, meaning it can create journal entries, the payroll is posted through it. If it lacks one, Claude prepares a balanced entry and hands it to you or your bookkeeper to key in.

Which ledgers accept a post through their connector changes by release. For that reason the skill tells Claude to check the capability before promising it, and never to name one particular ledger as the expected home for the entry.